The OpenID Connect (OIDC) discovery document of an Idira Secure Workload Access (SWA) trust domain lets you test whether Anthropic can fetch the domain's public keys for Claude Workload Identity Federation. Request the `oidc_discovery_url` value without credentials, from somewhere outside your network:

```bash
curl -sS "https://acme.secretsmgr.cyberark.cloud/api/swa/trust-domains/prod.example.com/.well-known/openid-configuration"
```

Here `acme` is a sample tenant subdomain and `prod.example.com` a sample trust domain. The `issuer` field must equal your issuer URL exactly. Next, request the URL given in `jwks_uri` and confirm that `keys` has content.